A family law attorney between hearings wants to know the next deadline on a matter, find a note her assistant left, and record the hour she just spent on a call, without leaving her conversation with Claude. The Clio plugin lets her work with her firm's records in Clio Manage. She can check a matter's status, parties and deadlines, find documents and notes, review tasks and the calendar, and log time. Changes to records are not made silently: Vincent, Clio's legal AI agent, asks before it creates or changes a record, and Claude puts that request to her. So when she logs the hour, she approves the request before the record is created. The plugin requires Clio Work.